The Padlet connector for Claude includes grading functions for Padlet, the visual board platform used by teachers, students, and teams. Users can grade student submissions and sync the grades to a connected learning management system (LMS). The sync runs via LTI, the Learning Tools Interoperability standard. The connector's Claude marketplace listing names Canvas and Schoology as examples of such an LMS.